**Briefing: tool names in the athletedata plugin**

The athletedata listing in the Claude marketplace summarises the plugin this way: it connects Garmin, WHOOP, Oura, Apple Health and 40+ apps so that Claude can analyse training, sleep and HRV (heart rate variability) and send workouts straight to a watch. The listing also names individual tools, which can be grouped by prefix.

**Apple Health.** Seven tools carry this prefix:

```
apple_health_get_body_composition
apple_health_get_hrv
apple_health_get_resting_hr
apple_health_get_run_stream
apple_health_get_sleep
apple_health_get_vo2max
apple_health_get_workouts
```

**Concept2.** Three names start with `concept2`: `concept2_get_result`, `concept2_get_results` and `concept2_get_strokes`. The first two differ only in the final letter.

**Other service prefixes.** The listed tools include `eight_sleep_get_sleep`, `garmin_get_activities` and `apple_calendar_get_events`.

**Analysis.** Two tools belong here, `analyze_dose_response` and `analyze_pattern`.

**Coaching notes.** The set consists of `coaching_note_create`, `coaching_note_get` and `coaching_note_delete`.

**Food log.** This group holds `food_log_entry`, `food_log_get`, `food_log_update` and `food_log_delete`.

**Remaining names.** `delete_workout_from_watch` and `athletedata_subscription_status` also appear among the plugin's tools.

Sleep shows up under two service prefixes, in `apple_health_get_sleep` and `eight_sleep_get_sleep`. The word get appears in every Apple Health and Concept2 tool name given above, while the coaching note and food log groups also contain names for creating, entering, updating or deleting.